**Q: Is there a way to approve one specific install command for a Claude Code plugin, instead of using `-y`?**

Yes, with `--accept-command <sha256>` on `claude plugin install`, which requires Claude Code v2.1.271 or later. It works in two steps. First run the install with `--json`. That run reports the displayed install command's `sha256` in `shownCommand`. Then pass the hash back:

```bash
claude plugin install formatter@my-marketplace --json
claude plugin install formatter@my-marketplace --accept-command <sha256>
```

The flag accepts the displayed command that has that hash and takes the place of `-y`. Pick one of them, because `--accept-command` can't be combined with `-y`. It matters only for plugins that need a command confirmed, since most plugins install without a prompt.